After an update, a data engineer noticed that a friend's model list offered a new option, while his own setup, which reached Claude through Amazon Bedrock, had not moved to it. The explanation lies in Claude Code 2.0.17.

That release of Anthropic's Claude Code added Haiku 4.5 to the model selector. With Haiku 4.5 chosen, Claude Code automatically used Sonnet in plan mode and Haiku for execution, an arrangement called SonnetPlan that applied by default. At that release, third-party providers, meaning Bedrock and Vertex, were not automatically upgraded yet. The engineer could upgrade manually by setting this variable:

```
ANTHROPIC_DEFAULT_HAIKU_MODEL
```

Access widened a few versions later, when Claude Code 2.0.21 added Haiku 4.5 as a model option for Pro users.